**Q: Fastest way to grab just one code block from a Claude Code reply?**

Run `/copy`. Claude Code 2.1.59 (February 26, 2026) added this command, which shows an interactive picker when code blocks are present. From the picker you select either an individual code block or the full response.

If you find that you always want the whole reply, version 2.1.63 (February 28, 2026) added an "Always copy full response" option to that picker. After it is selected, future `/copy` commands skip the code block picker and copy the full response directly. Since your goal is a single block, leave that option unselected, because choosing it removes the step where individual blocks are offered.